### Beta header, platforms and data retention at a glance

**Asked:** Filling in our team wiki entry for Claude Managed Agents. I have "GA, Claude API only, transcripts expire automatically." Can someone check that?

**Answered:** All three points need correcting.

- **Status:** Claude Managed Agents is in beta and uses the beta header `managed-agents-2026-04-01`.
- **Platforms:** it's offered, in beta, on the Claude API, Amazon Bedrock and Claude Platform on AWS. On Amazon Bedrock, the web fetch and web search tools are not available.
- **Retention:** sessions are stateful resources, and their transcripts persist until you delete them.

It's also worth noting ZDR (zero data retention). Claude Managed Agents is not eligible for it, with one exception: self-hosted Managed Agents under Legacy ZDR.